**Q: Cloud sandbox, so vault env-var credentials are available to me in Managed Agents. Do they always work there?**

Not always. A vault `environment_variable` credential shows the agent's shell an opaque placeholder and substitutes the real secret at egress. Three situations fall outside that design even in a Claude Managed Agents cloud environment:

- The client validates the key's format locally and rejects the placeholder.
- The secret must never leave your infrastructure.
- The call needs binaries that live on your host.

In each case, use a host-side custom tool: the agent emits `agent.custom_tool_use`, your own process runs the allowed call with its credentials, and it answers with `user.custom_tool_result`. Self-hosted sandboxes are a separate case for the same pattern, since they don't yet support these credentials.